Nothing has to be switched on before a supported Claude model, for example `claude-sonnet-5-6`, asks for two or three tools at the same time. A Claude API application should therefore expect that a response ending with `stop_reason` set to `tool_use` may contain more than one tool request, each in its own `tool_use` block. The feature behind this default is called parallel tool use, and it can be turned off when an application requires that.